Before a new customer's agents can get tokens for your MCP server, your authorization server needs a stored record of the complete Anthropic URL that identifies their organization, attached to their account or accounts. Accept the URL only over a channel that lets you confirm the customer's identity, and only if it starts with `https://identity.anthropic.com/issuers/`. This URL is the customer issuer in Claude Managed Agents workload authorization grants, a beta available by request, and you set it up once for each customer.